**Repository files vanished from a Cowork project**

When repository files disappear as you open a Cowork project's page, or as Claude begins work there, one of three things has happened: you disconnected GitHub, your organization switched it off, or your account lost the ability to open that repository. Restoring Claude's access through your account brings the files back. A failed connection to GitHub or an ended GitHub sign-in in Claude Desktop doesn't delete them. The files in question are GitHub file copies, which projects can hold when an organization deploys Claude Desktop with its own model provider and sets up the GitHub connector.